# Decision Guide: Setting Up legal-builder-hub When Time Is Short

The `legal-builder-hub` plugin (anthropics/claude-for-legal) discovers and installs community legal skills, and its cold-start interview configures it. These questions help in deciding how to proceed with limited time.

**Do you have only a couple of minutes?** Take the quick setup. In about 2 minutes it records your role and practice area(s) and applies working defaults for the registry watchlist and the update cadence. Its allowlist is permissive by default, which matters because `allowlist.yaml` is the file that gates installs.

**Are you worried about committing to the wrong settings?** Everything can be changed later. The plugin keeps a practice profile of trusted sources, update preferences and deployment context, alongside `allowlist.yaml` and an install log. The profile and update preferences sit in a plain-text file that the plugin reads every time.

**Do you expect long forms?** The skill tells Claude to put no more than 2-3 answerable prompts in a turn, counting subparts, so a question with 5 subparts counts as 5. Its test is whether you can reply without scrolling, and it favors structured tap-through questions where possible.

**Might you be interrupted?** Start anyway and say "pause", "stop" or "let me come back to this" when you need to leave. Claude is told to write a partial configuration to `~/.claude/plugins/config/claude-for-legal/legal-builder-hub/CLAUDE.md`, headed by a `<!-- SETUP PAUSED AT: [section name] ... -->` comment. Fields you have not answered carry `[PENDING]`, a marker distinct from `[PLACEHOLDER]`. To return, run:

```
/legal-builder-hub:cold-start-interview
```

You are then offered a choice between resuming and starting over, and the questions you already answered are not to be repeated.